Public Holdings, the Claude marketplace connector that brings a Public investment portfolio into Claude, has three tools for tax lots. They are `get_tax_lots`, `get_tax_lots_csv` and `get_tax_lots_for_symbol`. All three names start with `get_tax_lots`, and two of them add a suffix to it, `_csv` in one case and `_for_symbol` in the other.